A tech lead has been copying review instructions from a packaged add-on into each repository by hand so that Claude can use them in CI. The Claude Code GitHub Action can install plugins itself through two optional inputs. `plugin_marketplaces` is a newline-separated list of plugin marketplace Git URLs, and `plugins` is a newline-separated list of plugin names to install before execution.

```yaml
- uses: anthropics/claude-code-action@v1
  with:
    anthropic_api_key: ${{ secrets.ANTHROPIC_API_KEY }}
    plugin_marketplaces: "https://github.com/anthropics/claude-plugins-official.git"
    plugins: "code-review@claude-plugins-official"
```

Entries in `plugins` take the form `plugin-name@marketplace-name`, and the marketplace name comes from the marketplace's own manifest rather than its repository URL. To add more marketplaces or plugins, put each on its own line. A skill packaged in an installed plugin runs when `prompt` holds its namespaced name, `/plugin-name:skill-name`.